**`claude plugin install` and missing source directories**

`claude plugin install` is the command that fails when a Claude Code marketplace entry has a relative `source` pointing to a directory that doesn't exist. `claude plugin validate` passes such an entry, so validation gives no sign of the problem. The install error takes the form below, where `<path>` is the absolute location that Claude Code checked.

```text
Source path does not exist: <path>
```